Orders reach a commercial print shop with rambling instructions about paper, folds and trim. The shop's job-ticket program is written in C#, and its developer wants a button that has Claude Opus 5.6 condense those instructions for the press operator.

The Anthropic C# SDK handles the call. Its NuGet package is named `Anthropic`:

```bash
dotnet add package Anthropic
```

Two namespaces are imported, `Anthropic` and `Anthropic.Models.Messages`. The client is a `new AnthropicClient()`, and `client.Messages.Create` must be awaited. Its argument is a `new()` initializer with three properties: `Model`, set to the constant `Model.ClaudeOpus5_6`; `MaxTokens`; and `Messages`, which holds a `UserMessageParam` whose `Content` is the text to send.

```csharp
using Anthropic;
using Anthropic.Models.Messages;

var client = new AnthropicClient();
var message = await client.Messages.Create(new()
{
    Model = Model.ClaudeOpus5_6,
    MaxTokens = 1024,
    Messages = [new UserMessageParam { Content = "Condense: 500 flyers, matte stock, tri-fold." }]
});
Console.WriteLine(message);
```